Step 2 of the `report-pack` skill in Anthropic's Small Business plugin has Claude invoke `business-pulse` once the report pack has run, passing it the same period the pack covered. `business-pulse` returns cash, sales trend, pipeline, a watch list and the one thing needing attention. The skill describes the pulse as context, not a second report, meant to answer the question the pack always raises: "the numbers moved, but is the business fine?"